**The three `aws iam` calls of the claude-for-msft-365-install Bedrock setup**

The claude-for-msft-365-install setup wizard makes three `aws iam` calls so that the Claude Office add-in can call AWS Bedrock directly. `create-open-id-connect-provider` registers an OpenID Connect (OIDC) identity provider for the issuer `login.microsoftonline.com/<TENANT_ID>/v2.0`, where the tenant ID is the organization's Azure tenant. `create-role` makes an IAM role named `ClaudeBedrockAccess`. `put-role-policy` adds a policy named `BedrockInvoke` to that role.

```bash
ISSUER="login.microsoftonline.com/${TENANT_ID}/v2.0"

aws iam create-open-id-connect-provider \
  --url "https://${ISSUER}" \
  --client-id-list "${CLAUDE_APP_ID}" \
  --thumbprint-list "${THUMBPRINT}"
```